Picture an Amazon S3 bucket that passed Anthropic's check on Monday, stopped working that night, and was checked again on Tuesday without a result. In the Enterprise Frontier Safeguards beta, this customer-owned bucket would keep Monday's status and Monday's last-checked time, and the Admin API would still report `healthy` as `true`. Tuesday's run is an inconclusive daily check, which changes neither the status nor the last-checked time.